Grace runs a flower shop and hurt her ankle last month. Claude has researched exercises and put together a tidy recovery routine for her, and she is tempted to begin tonight.

She should take it to her doctor or physical therapist first. That step applies to any exercise routine that Claude has researched, and especially to one for injury recovery or pain management. Claude draws on reputable sources, but its research does not replace medical advice. A healthcare provider can confirm that the exercises suit Grace's specific condition, suggest modifications based on their assessment of her, and warn her about movements to avoid.

Grace treats the routine as a starting point for discussion with her healthcare team rather than a replacement for professional guidance. She brings it to her next appointment and holds off on the exercises until then.